An integrator named Felipe must connect his MCP client to two protected HTTP servers whose login services cannot accept a web address as an app's ID. One operator has already given him an ID. The other runs a service that hands out credentials on request.

MCP authorization (specification version 2026-07-28) covers both cases. For the first, his app is a pre-registered client and simply uses its existing `client_id`. For the second, it uses Dynamic Client Registration: the client sends `POST /register` to the authorization server and receives client credentials in return. Dynamic Client Registration is deprecated and remains only for backwards compatibility with authorization servers that do not support Client ID Metadata Documents, the mechanism in which an HTTPS URL serves as `client_id`. Either way, the client MUST hold a client ID before starting the authorization flow.